**Just want to look at Claude Code usage, no scripting**

*Engineering manager here, not much of an API person. Everybody signs in to Claude Code with our claude.ai Team plan. Is there a screen that shows their usage?*

Yes: the Analytics dashboard in claude.ai. It is available on Team and Enterprise plans and tracks Claude Code usage from subscription sign-ins. Setup details are at https://code.claude.com/docs/en/analytics.

The Claude Code Analytics API would not help in your case. It leaves out subscription-plan usage, which is attributed to the claude.ai organization, and the Admin API it belongs to is not available to organizations on the claude.ai Team plan. Don't confuse the claude.ai dashboard with the Claude Code Analytics dashboard in the Claude Console, which is a separate page.